**How do the `fine-grained-tool-streaming-2025-05-14` header and the `eager_input_streaming` field interact? Which one wins?**

Both control the Claude API's fine-grained tool streaming, which streams tool input without buffering or JSON validation. The per-tool field replaces the beta header, so use the field. When a request does send the header, the outcome depends on each tool's definition:

- With the field unset, the header turns fine-grained streaming on for that tool.
- With the field set to `true`, the tool uses fine-grained streaming, as it would without the header.
- With the field set to `false`, the tool keeps buffered streaming despite the header.

The header also can't share a request with a computer use or browser use toolset entry. The API rejects that combination.